# Worked Example: Prototyping a Homepage at Zapier with Claude Cowork

Zapier's product marketing team uses Claude Cowork to prototype new homepage messaging before involving design or engineering. Anthropic's guide "Deploying Claude across your organization" describes the workflow as deliberately light.

**Setup.** Joe Stych, Head of Product Marketing at Zapier, described the connections he made: "I connected Claude Cowork to our homepage, a custom skill with our PMM guidelines, and our internal tools through MCP so it could pull from Slack threads, Glean searches, whatever context it needed." PMM refers to product marketing.

**Inputs.** The operator gives Claude the existing homepage as a baseline and loads the custom skill, which encodes the team's voice, positioning intent and page-structure conventions. The operator then points Claude at the new direction and asks for a revised concept.

**Run.** In Zapier's workflow, Claude navigates to the live page, identifies the core modules and generates an HTML mockup aligned to the new positioning. The mockup has enough fidelity to evaluate copy direction and page structure before anyone opens Figma.

**Review.** The operator gives directional edits while Claude Cowork regenerates, and keeps working on other things in parallel. Stych said: "After 15 minutes I'm sharing it with our team to build on."

**Placement on the adoption levels.** In the guide's scheme, writing a skill marks Level 2, as when a sales rep turns manual call preparation into a /call-prep skill. Level 4 is a curated, maintained bundle of skills, subagents and connectors defining how a department works with Claude. The guide calls Zapier's skill "a Level 2 asset doing Level 4 work," since anyone on the team can pick it up with the PMM context included.